# Annotated sequence: a session goes idle at its first web search

Below is the order of events when a `web_search` setting in Claude Managed Agents (beta, header `managed-agents-2026-04-01`) passes validation and later stops being valid. The same sequence applies to `web_fetch` settings.

**1. The agent is created.** Its toolset entry for `web_search` includes `allowed_domains`, the list of the only hosts the tool can reach. The API validates the entry and accepts it.

**2. The session first initializes the tool.** A second check of the configuration happens at this moment. Earlier acceptance carries no guarantee here.

**3. `session.error` is emitted.** The setting no longer passes.

**4. The session returns to `idle`.** No retry follows, so waiting accomplishes nothing. The next move belongs to the application.

**5. The application updates the session's tools.** An idle session accepts new `allowed_domains` or `blocked_domains` lists through a tools update, and the new lists govern the rest of that session. This mechanism is available on any idle session, with or without a preceding error. The API validates the supplied `tools` on this request, so a malformed domain is rejected with a 400 `invalid_request_error`.

**6. The application updates the agent.** The corrected value goes into the agent as well. This step serves future sessions, which then begin with the fixed configuration.

**7. The application sends a new `user.message`.** This continues the session that stopped.

Steps 5 and 6 target different objects. Step 5 repairs the session at hand, and step 6 repairs the definition that new sessions start from.